Grace, a QA engineer, is building a Claude Code mod, a JavaScript plugin whose pane shows how many test cases she has checked. Her plan was to adjust the number inside the same function that draws the pane, since the number is already at hand there.

That plan doesn't work with `$.state`, the reactive state that lasts for a session. The drawing function is the `ui.render` hook, and it can read state but can't write it. Writes belong in a callback such as `onPress` or `onSubmit`, or in a hook for another event, such as `session.start`.

```javascript
const checked = atom({ plugin: 'qa-tally', key: 'checked' }, 0)

// In ui.render: read only
const n = await read($, checked)

// In a Button's callback: write
onPress: () => update($, checked, (value) => value + 1)
```

The button is created while drawing, but its callback runs on the press. The write then makes Claude Code redraw the pane.